Attaching a file or pasting a long text into a Claude tab conversation in Claude Desktop on third-party (3P) leaves a copy on disk, in the `uploads/` subdirectory of that session's working directory. Files that Claude produces go to a subdirectory named `outputs/` in the same working directory. For the session audit log of a single task or Chat conversation, look for `audit.jsonl` in that directory. These working directories sit under `local-agent-mode-sessions/` in the app's application-data directory.